# How Claude Tag organizes its memory

Claude Tag, the Claude that people address as `@Claude` in Slack, keeps memory by channel. Every channel, public or private, has its own notes, and those notes aren't organized by person. The memory belongs to the channel, not to whoever was talking.

Memory builds up from three sources. A person can give Claude an instruction to keep, such as "remember for this channel: reports go out as tables." Claude also saves facts without being asked while it works, such as a decision the channel reached. Finally, Claude can read past sessions in the channel when asked to look back.

Within a workspace, notes come in two kinds. **Channel notes** cover one channel: its conventions, who owns what, and decisions made there. Claude reads them while working in that channel. **Workspace notes** cover what applies everywhere, such as organization-wide conventions. Claude can add to them from any public channel and reads them in all channels of the workspace, including private ones. A convention saved as a workspace note in #data-eng is therefore available in #analytics, while a note kept for #data-eng itself stays in that channel's notes.

The location of the work sets the rules:

| Location | Claude reads | Claude saves to |
| :- | :- | :- |
| Public channel | Its channel notes and the workspace notes | Its channel notes, or the workspace notes for something workspace-wide |
| Private channel | Its channel notes, plus the workspace notes as read-only | Its channel notes only |
| Group DM | That group DM's notes only | That group DM's notes only |

Other workspaces stay separate from all of this.